**I'm new to this and trying to see what Claude gets access to. What tools come with Mend AppSec MCP?**

The Claude marketplace listing for Mend AppSec MCP, which brings Mend.io application security data into Claude, shows fourteen tools. Nine of them are these:

- `mend-code-security-assistant`
- `mend-dependencies-assistant`
- `mend-findings`
- `mend-get-finding-details`
- `mend-get-mcp-rules`
- `mend-get-projects-tree`
- `search_docs`
- `mend-cli`
- `mend-suppress`

The remaining five share the prefix `mend-custom-sast-protocol-` and end in `guide`, `validate`, `upload`, `download` and `approve`. Note the naming difference: `search_docs` uses an underscore and has no `mend-` prefix, while every other tool name begins with `mend-` and uses hyphens.